During live online auctions, bidders type questions such as "Is shipping included?" and need Claude Sonnet 5.5 to reply directly, with no reasoning phase beforehand. The developer's first instinct is to send `"disabled"` as the thinking type.

On Claude Sonnet 5.5, the right value is `thinking: {"type": "between_tools"}`, not `"disabled"`. It works when `effort`, the setting for how many tokens Claude spends, is `low`, `medium` or `high`. At `xhigh` or `max` it returns a 400 error. With the Python SDK:

```python
client = anthropic.Anthropic()

response = client.messages.create(
    model="claude-sonnet-5-5",
    max_tokens=4096,
    messages=[{"role": "user", "content": "Is shipping included on lot 42?"}],
    thinking={"type": "between_tools"},
    output_config={"effort": "low"},
)
```

One restriction applies in this mode: effort can't change mid-conversation. If a bidder's later question seems to deserve more work, a per-message `output_config.effort` at a different level returns a 400 error. Varying effort by turn requires adaptive thinking.